Sold-out options, odd prices, confusing names and unclear instructions are mistakes that can sit in an Etsy listing's variations, such as sizes and colours, or in its personalization fields for buyers. A seller who asks to have the options reviewed for problems like these is served by a skill in the Claude marketplace plugin Variations & Personalization for Etsy. That skill is named `check-options`.